`MessageAccumulator::isComplete()` reports whether a Claude API stream ran to its end. In the Anthropic PHP SDK, `MessageAccumulator` collects stream events into a final message, and `isComplete()` gives `false` if the stream ended early. Its place is between the `foreach` loop that calls `accumulate($event)` and the call to `message()`:

```php
if (!$accumulator->isComplete()) {
    throw new RuntimeException('The stream ended early');
}

$message = $accumulator->message();
```